# Keeping secrets and .env files out of a Claude Code conversation

Claude Code doesn't scan an entire repository; it opens just the files that a task calls for. A secrets file could still be among them, for instance if you request it by mistake. To make chosen files unreadable regardless of what you ask, block them in `.claude/settings.json`. The mechanism is a Read deny rule, and this example covers `.env` files:

```
"Read(.env*)"
```